**Which Google Admin setting determines whether people get a consent screen or a block for the Claude Console? Claude Models on Google Cloud (Anthropic managed).**

Check **Unconfigured third-party apps**, found in the Google Admin console at **Security > Access and data control > API controls > Settings**. Your Google Workspace or Cloud Identity administrator controls it, and it matters because Google treats the Claude Console as a third-party app. With any value other than **Allow users to access any third-party apps**, Google can block people rather than show them the consent screen, and they can't use the Claude Console until the administrator allows it. Allowing the app might also be necessary when the administrator restricts Google services.